# Decision Guide: Tuning Thinking, Tokens and Timing in the Python Agent SDK

Four needs come up often when you configure `ClaudeAgentOptions`. Each maps to a different field.

| If you need to | Set | Default |
| :- | :- | :- |
| Control extended thinking behavior | `thinking` (`ThinkingConfig`) | `None` |
| Choose an effort level for thinking depth | `effort` (`EffortLevel`) | `None` |
| Give the API a token budget | `task_budget` | `None` |
| Receive partial message events | `include_partial_messages=True` | `False` |
| Flush mirrored transcripts after every frame | `session_store_flush="eager"` | `"batched"` |

**Thinking.** New code should use `thinking`. The older `max_thinking_tokens` field is deprecated, and when both are present `thinking` takes precedence. The `effort` field is a separate option that sets thinking depth by level.

**Budget.** Choose `task_budget` when the limit is a number of tokens on the API side. Pass it as `{"total": <int>}`, for example `{"total": 50000}`. It travels as `output_config.task_budget` together with the `task-budgets-2026-03-13` beta header. A dollar limit is a different option: `max_budget_usd` stops the query when a client-side cost estimate reaches the value, and the estimate can pass it, so leave headroom.

**Streaming.** Turn on `include_partial_messages` when your code wants partial message streaming events. They are yielded as `StreamEvent` messages.

**Flushing.** This choice matters only if you set `session_store`, the option that mirrors transcripts to an external backend, because `session_store_flush` is ignored when the store is `None`. Keep `"batched"` to flush once per turn or when the buffer fills. Pick `"eager"` for a background flush after every frame.